**Q: I'd love to show Claude what a well-formed call looks like for the text editor tool and for code execution. Does the Claude API have a field for that?**

The field is `input_examples`, which holds example input objects that demonstrate how to call a tool. It covers one of your two cases.

The text editor tool (`text_editor_20250728` for Claude 4 and later models) is an Anthropic-schema client tool, meaning that Anthropic defines the schema and your application runs the calls, so it accepts `input_examples`. User-defined tools accept it too.

Code execution is a server tool that runs on Anthropic's infrastructure, and server tools don't support the property. Three client entries are also excluded: the wait tool (`wait_20261101`), `computer_toolset_20260801` and `browser_toolset_20260801`.